**New enrollment link, same "already linked" message**

*Third link I've generated for this Claude Platform user profile, and the customer still gets "This partner profile is already linked to a different organization". Doesn't the newest link win?*

No. A user profile (the record whose ID marks one end customer's requests) links to a single Anthropic organization, and Anthropic's Verification Portal won't link it to another while the existing link stands. Generating more enrollment links changes nothing.

The sequence that works has two steps. First, an admin or owner of the organization that currently holds the profile unlinks it in the portal, under **Linked accounts**. Once that's done, your platform creates a new enrollment link and sends it to the end customer.